**Q: Merged the policy file with `mode: observe`. How do I confirm Claude Approvals is working?**

Open another pull request on GitHub. It has to be a non-draft pull request into the default branch, separate from the one that added `.claude/approvals.yml`. A check named **Claude Approvals** appears on it, and the check's title starts with **(observe mode)**.

That prefix tells you the policy is being observed and not enforced: the check shows what the policy would decide about who has to approve, and it normally counts as passing. If no check appears, first confirm that the pull request isn't a draft, that it targets the default branch, and that the policy file is in the repository's root on the default branch.